**Worked example: what one Claude for Outlook message carries**

Dana uses Claude for Outlook, a Claude for M365 add-in, with a Claude account. She has two skills and one plugin turned on, and she agreed earlier to build a writing style guide from her sent mail. She types: "Keep my drafts shorter from now on."

The request to the model endpoint includes:

- The Instructions field from Settings, without the short writing-style note that versions from April 13 to 17, 2026 placed there between two marker lines.
- Text she wrote or allowed in the Writing style field.
- The style guide, because a guide built from sent mail is sent only for the user who agreed to build or use it.
- The scratchpad, which accompanies every message sent in Outlook.
- The name and description of both skills. A skill's instructions and Markdown files follow when Claude uses it.
- The plugin's name and description, with the names of its skills and connectors. This item depends on the Claude account sign-in, under which turning skills off in her organization's Claude settings would stop the skill and plugin descriptions alike.

Since Dana described how drafts should sound, Claude can propose changing one line of Writing style, or one sentence of a long line. A card shows the new and replaced text, and nothing is saved unless she allows it. No sent mail is read. With "Let Claude suggest improvements" turned off under Instructions, no proposal would come.

Her style guide, draft preferences, and scratchpad are neither synced nor backed up on a server. She can delete them from the device, with exceptions: saved conversations can still hold scratchpad text, for example.